After dozens of revisions, the prompt behind an auction house's lot descriptions is full of small fixes, each added to correct something an OpenAI model once did. The developer swaps the base URL, key and model name, runs the prompt unchanged on Claude, and prepares to score the output.

Before trusting that score, she should look at the prompt itself. Anthropic's OpenAI SDK compatibility layer makes it possible to evaluate Claude models with a few code changes, and comparing model capabilities is its main purpose. A prompt that has been adjusted extensively, however, is likely to be well tuned to OpenAI specifically, and that is a consideration for output quality. Anthropic suggests reworking such a prompt for Claude with the help of its Prompting best practices guide. She can then run the reworked version through the same OpenAI SDK code and score those descriptions.